# Decision Guide: Moving or Sharing Work in Claude

The Claude changelog lists three features that change where something lives or who can reach it. The right one depends on what the item is and where it needs to go.

**The item is a chat, and it belongs in a project.** Move it. Claude users can move their own chats into their private projects. The chat must be the user's own and the destination is one of the user's private projects. This option is in beta on Pro, Max, and Ultra plans.

**The item is a thread, and someone else needs to read it.** Share it by link. A Claude user can share a thread from a personal project this way, and signed-in viewers can read it. Link sharing for threads is a beta feature.

**The item is a skill, and a whole group should have it.** Use group sharing, which is available to Claude Enterprise organizations. It works once an admin has turned on group sharing for skills and has allowed sharing with that group.

A short check before choosing:

- For a chat move, confirm that the plan is Pro, Max, or Ultra.
- For a thread link, confirm that the thread comes from a personal project and that the readers will be signed in.
- For a skill, confirm that the organization is on Claude Enterprise and that an admin has completed both steps for the intended group.